**Carrying credit findings from a Claude conversation into Excel**

Findings from a first credit review with Claude, for example that fixed charge coverage of 1.18x at FCCR!D14 fails a 1.20x minimum, reach the spreadsheet stage only if the analyst brings them along. The way to do so is to request a single paragraph from Claude listing cell references and policy exceptions, open the workbook, and paste the paragraph into the sidebar. This manual step is needed because Claude for Excel opens a separate conversation without the earlier one's content.